Subtitle files at a small film distributor are fixed by an agent from the Claude Opus 4.1 days. It edits the files, runs timing scripts and clicks through a desktop video player. A "revert last change" button asks the file-editing tool to step back. The owner wants it on Claude Fable 5.2.

The agent uses the text editor, code execution and computer use tools. Code from Claude Opus 4.1 or earlier moves all three to their latest versions. The text editor must be named `str_replace_based_edit_tool`, and any code that uses its `undo_edit` command has to be removed, so the revert button can't rely on it.

For computer use, stopping at `computer_20251124` isn't enough. Claude Fable 5.2 returns a 400 error for that tool everywhere except Amazon Bedrock. Declare `computer_toolset_20260801` instead and update the agent loop for the toolset.